`view` is a query parameter on the beta Claude Managed Agents memory store operations on Amazon Bedrock. It decides whether a `memory` or `memory_version` object in the response carries its `content`. Retrieve operations default to `full`, while list, create and update operations default to `basic`. List Memory Versions is a list operation, so each version's `content` is `null` unless the request passes `view=full`. With `full`, a list page holds at most 20 items.

```http
GET /anthropic/v1/memory_stores/{memory_store_id}/memory_versions?view=full
```